Kofi maintains an internal tool that logs a museum's virtual tours. One day Zoom answers that it cannot find the authentication for his access token. He has rechecked his credentials twice and wants to know whether to keep digging in his own code.

The OAuth error reference in the Zoom plugin, a partner-built Claude plugin for planning, building and debugging Zoom integrations, lists this as error 4737, "Can not find the authentication for the access token." The described cause is that the refresh token, which an app uses to renew its access, isn't found in the DynamoDB table, a database table.

The reference gives one mitigation for 4737: contact Zoom and request to reauthorize the app. Kofi's next move is that request to Zoom.